Halfway through a long multi-step job in her terminal, Carla runs out of usage and the job pauses. She logs in with a second account, expecting the work to pick up, and nothing moves.

Claude Code 2.1.327 (November 17, 2026) changed this behavior for workflows. A workflow paused at a usage limit in the terminal now stays paused after a login. The pause lasts until one of two things happens:

- the earlier login returns, or
- the user types a prompt.

A login with a different account doesn't restart the workflow on its own. Carla can type a prompt in the session to end the pause, or she can go back to the login that was active when the workflow reached its usage limit.